**Q: I finished a long Claude Code session and Claude figured out a lot about my repo along the way. Is there an official plugin command that saves that for next time?**

Yes. The claude-md-management plugin in Anthropic's claude-plugins-official GitHub repository provides a slash command for this:

```
/revise-claude-md
```

Its description reads "Update CLAUDE.md with learnings from this session". CLAUDE.md is the file that holds project memory for Claude Code. The command tells Claude to review the session for learnings about working with Claude Code in that codebase, then to update CLAUDE.md with context that would help future Claude sessions be more effective. The plugin's README recommends it for the end of a session that revealed missing context.